**The Claude Code install URL keeps giving me a web page. What are my options?**

*I'm in a supported country and just want it installed.*

Network issues, regional routing or a temporary service disruption can make the URL return something other than the script. Start by waiting a few minutes and rerunning the original command, since the problem is often temporary.

The other option is a different install method. On macOS, use Homebrew:

```bash
brew install --cask claude-code
```

On Windows, use WinGet:

```powershell
winget install Anthropic.ClaudeCode
```

There's a tradeoff: unlike a native install, a Homebrew or WinGet install of Claude Code doesn't update itself by default. Also, if your error is a bare curl 403, check network connectivity first, because these installers reach the same hosts.